**Quick one: there's `ListFiles` and there's `GetFile` on Claude Platform on AWS. Where's the line between them?**

`ListFiles` authorizes only the collection route, `GET /v1/files`. `GetFile` authorizes reads of an individual file, and that means two routes: metadata at `GET /v1/files/{id}` and content at `GET /v1/files/{id}/content`. Since both share one IAM action, a principal with read-only access can download file bytes, not merely list files.

Files have two more actions, both for writes. `CreateFile` covers `POST /v1/files`, and `DeleteFile` covers `DELETE /v1/files/{id}`. All four live in the `aws-external-anthropic` namespace.